**Troubleshooting: a stored enrollment URL is past its validity**

*Applies to:* Create Enrollment URL (`POST /v1/user_profiles/{user_profile_id}/enrollment_url`) in the beta User Profiles API, which creates Verification Portal links from Claude Platform on AWS. On the Claude API, an action URL is created instead.

**Situation.** An application created an enrollment URL, saved only the link, and sent it to the end customer later. Nobody can tell whether the link is still good.

**Cause.** The endpoint returns more than a link. Its result is a `BetaUserProfileEnrollmentURL` object, which wraps a URL meant for the entity that a user profile represents, so that the entity can enroll in a program. A 200 response looks like this:

```json
{
  "expires_at": "2026-03-15T10:15:00Z",
  "type": "enrollment_url",
  "url": "https://platform.claude.com/user-profiles/enrollment/M3J0bGJxZ2ppMnptbnB1"
}
```

The `url` is valid only until `expires_at`. An application that discards `expires_at` has lost the value that says when the link stops being valid.

**Checks.**

- Look at `expires_at`, the expiry time, and parse it as an RFC 3339 date-time string. Compare it with the time at which the end customer would open the link.
- Verify that the value sent to the end user was the `url` field, which is the enrollment link itself.
- Look at `type`. In this object it is always `"enrollment_url"`, so any other value means the saved data is not an enrollment URL object.

**Fix.** Keep `expires_at` together with `url`, and send a link only while its expiry time lies in the future.